**Q: `fallbacks: "default"`: which header, which platforms?**

The header is `server-side-fallback-2026-07-01`, and it's required. The parameter is in beta on two platforms: the Claude API and Claude Models on Google Cloud (Anthropic managed).

With `fallbacks: "default"` set, a request that Claude Fable 5.2 declines is re-run on another model from the permitted fallback models. A declined request is one that ends in `stop_reason: "refusal"`, with the category in `stop_details.category`. Using the parameter is optional, because building your own retry is the alternative. If you run Claude Fable 5.2 on a platform outside those two, such as Amazon Bedrock or Microsoft Foundry, plan on writing that retry yourself.